Caching and context retention do different jobs in the HTTP service behind a Claude support chatbot. Caching concerns efficiency: it can improve response times and reduce unnecessary API calls. Context retention concerns the conversation itself: the service maintains context when a user navigates away and returns, which is important for continuity. Both are characteristics that the service could have once the chatbot's code has been wrapped in an API.